**The unlink endpoint's required field and beta header**

The Linked billing unlink endpoint in Claude Platform OAuth (a Beta Service; details can change) ends every connection of your app on a customer's user profile. It needs `oauth_app_id`, your app's client ID, and returns `400` when that field is absent or isn't in the form of a client ID. It returns `404` either when the profile doesn't exist or when the beta header is missing. Here `ANTHROPIC_AUTH_TOKEN` holds your operator service account's access token:

```bash
curl https://api.anthropic.com/v1/user_profiles/uprof_01HV9Z/unlink \
  -H "authorization: Bearer $ANTHROPIC_AUTH_TOKEN" \
  -H "anthropic-version: 2026-10-21" \
  -H "anthropic-beta: user-profiles-search-2026-08-30" \
  -H "content-type: application/json" \
  -d '{"oauth_app_id": "clid_01ABcDeFgHiJkLmNoPqRsTuV"}'
```